**I've always pictured Claude looking up its answers in a giant archive of everything it was trained on. Is that right?**

That picture is mistaken. Anthropic's models do not store text the way a database does. Once training is finished, the models have no access to the original training data and do not pull from it. Training serves a different purpose: large language models such as Claude are trained on content like text, images and multimedia to learn the patterns and connections between words and content. Anthropic explains this in its privacy guidance for consumer products such as Claude Free, Pro and Max, as one reason it is limited in identifying an individual's information in training data.